Sofia handles tooling at a design agency that builds client websites in GitLab. She wants teammates to know at a glance when a comment on an issue came from Claude, and she is unsure what kind of account to create.

Claude Tag's GitLab connector uses a GitLab user that exists only for Claude, for example `claude@yourcompany.example.com`. The kind of account depends on the agency's GitLab tier. On GitLab Premium or Ultimate, a service account is the cleanest fit because it is clearly non-human. On other tiers, a regular user works the same way, and Sofia treats it as a bot seat.

Whichever she creates, she sets its display name and avatar to what the team should see, since those appear on Claude's comments and issue activity in GitLab.